**`This runner couldn’t reach bitbucket.org over SSH`**

In a Claude Code self-hosted environment, the messages `This runner couldn’t reach bitbucket.org over SSH` and `could not reach bitbucket.org over SSH` report that the self-hosted runner failed to connect to bitbucket.org through SSH. The runner's log contains SSH config steps. Follow those steps yourself, or ask the team that manages the runner to follow them.